**Porting my advisor config to Claude Managed Agents: can I paste the tool entry over?**

*In the Messages API I list an `advisor_20260301` tool and limit it with `max_uses`. I planned to reuse that as is.*

That entry doesn't carry over, since the two products configure the advisor differently. The advisor, which is the higher-intelligence model that a faster executor model consults mid-generation, is a `tools` entry in the Messages API. In Claude Managed Agents you set `advisor` inside the agent's `multiagent` block instead.

Your limit doesn't transfer either. Managed Agents has no `max_uses` option and no `max_tokens` option for the advisor, so those two settings stay on the Messages API side. The advisor tool is in beta.